For several months a nurse has had his bank accounts connected to Claude. He is now cancelling his paid plan for good and assumes the connections will disappear along with the subscription. They won't. With Personal Finance in Claude, banks stay linked until the user unlinks them, and Personal Finance can't be opened after the paid plan ends. Someone who doesn't plan to come back should therefore unlink their banks before the plan ends. A cancelled Claude Pro, Max, or Ultra plan remains usable until the end of the current billing period, so the nurse should unlink each bank during that time, while Personal Finance is still open to him.